A fantasy football app simulates the rest of the season in a job that lasts minutes. Its developer gave Claude a home-made status tool, and the only options left to Claude are to call it over and over or to end the turn with nothing useful to say.

For async tools, the Claude API supplies a third option, the wait tool. On a model that supports async tools, it lets Claude wait for a result. Declare it in `tools`:

```json
{ "type": "wait_20261101", "name": "wait", "max_wait_seconds": 600 }
```

Declaring it creates an obligation for the app's tool loop. Claude can call `wait` in any response, including one where no simulation is in progress, and the application has to answer every such call with a `tool_result`. When nothing is running, it answers at once, and Anthropic's recommended `content` is `No call is running.`